The `gcloud services` commands cover both enabling and checking the services for Claude Models on Google Cloud (Anthropic managed), Anthropic's Claude API reached through a Google Cloud project. Substitute your project ID for `my-project-id`.

```bash
gcloud services enable claude.googleapis.com \
  anthropic-managed-claude.cloudpartnerservices.goog \
  --project=my-project-id

gcloud services list --enabled --project=my-project-id
```

Both service names should appear in the list output. Enabling happens one time for each project, and the Claude page or **APIs & Services** can do it in place of the CLI.